The Interceptors Working Group of the Model Context Protocol (MCP) standardizes the protocol-level interface for interceptors, the planned components that validate or transform context operations. It does not standardize host internals. Client-specific hook implementation details are explicitly out of its scope, and the example its charter gives is Claude Code's internal hook execution engine.